**Who touches files in a Claude Code workflow**

Reading files, writing them, running commands, and using a library are all jobs for agents in a Claude Code dynamic workflow. The JavaScript script that drives the run can't reach the filesystem or a shell itself; it describes the work in a prompt and hands it off with `agent()`, which spawns one subagent:

```javascript
const audits = await pipeline(found.files, file =>
  agent(`Audit ${file} for missing authentication checks.`, { label: file }),
)
```

Here `found.files` is a file list an earlier agent returned, and `pipeline()` runs one agent per item. Pulling a module into the script isn't an option either, since any script that contains `import()` fails before its run begins.